**Glossary: `alias`, `profile`, `provider` and `providers`**

Four similar-looking words control which Claude API credential a resource uses in Anthropic's Terraform provider.

**Default block.** The `provider "anthropic"` block without an alias. Any resource that has no `provider` line falls to it. Written as `provider "anthropic" { organization_id = var.organization_id }`, it uses what the environment supplies, for instance a federation profile in `ANTHROPIC_PROFILE` or the active `ant auth login` profile.

**`alias`.** The name of an additional block. One configuration can work as several identities, with one aliased block per extra identity.

**`profile`.** The argument that ties a block to a single credential. A block with `alias = "research"`, `organization_id = var.research_organization_id` and `profile = "research"` uses the research profile alone.

**`provider`.** The line through which one resource or data source chooses a block. Because each block should carry only the access it needs, a configuration that mixes organization resources with Managed Agents resources keeps a workspace credential on the default block and organization access on an alias. That alias can't set `workspace_id`, and each organization resource or data source must name it:

```hcl
# Profile from `ant auth login --profile admin --scope org:admin`.
provider "anthropic" {
  alias           = "admin"
  organization_id = var.organization_id
  profile         = "admin"
}

resource "anthropic_workspace" "research" {
  provider = anthropic.admin
  name     = "research"
}
```

**`providers`.** The plural form, for modules:

```hcl
module "research" {
  source    = "./modules/research"
  providers = { anthropic = anthropic.research }
}
```

For a complete configuration, including a module instantiated twice, see `managed-agents/multiple-identities` among the provider repository's examples.